Luis is writing a typed wrapper around Claude Managed Agents for an accounting platform. A teammate asks him how many kinds of add-on ability the wrapper has to handle when one is loaded into the environment where a session works.

These are skills, and the beta Agents API describes them with `BetaManagedAgentsSkillParams`. A value of that type specifies a skill to load in the session container. It is a union with two members: `BetaManagedAgentsAnthropicSkillParams`, for an Anthropic skill, and `BetaManagedAgentsCustomSkillParams`, for a custom skill.

So Luis's wrapper needs two cases. He gives it one branch that builds the Anthropic skill form and another that builds the custom skill form. Either result is a valid `BetaManagedAgentsSkillParams`, and both serve the same purpose of naming a skill for the session container to load.